**Stopping per-action questions on a site flagged by the safety check**

Users of Claude Desktop on third-party (3P) may find that Claude asks before each action on a particular site in the built-in browser. One reason is Anthropic's site safety check, which flags some sites for confirmation rather than blocking them. Those questions are the behavior of the default `allow` site policy.

An administrator can remove them by setting `builtinBrowserDefaultDomainPolicy` to `block` and naming the site in `builtinBrowserAllowedDomains`. That switch also means Claude opens only allowed sites. Listing a site doesn't help when the check blocks it rather than flags it.